**How a $25 limit appears on a deployment**

A limit of $25 is written as the string `"2500"` in the Claude Managed Agents beta, because the amount is given in cents. The sample deployment (a configured agent instance) returned by `GET /v1/deployments/{deployment_id}` on the Claude API shows that value like this:

```json
{"type": "limit", "max_list_cost": {"amount": "2500", "currency": "USD"}}
```

The figure sits in `max_list_cost.amount`, and the whole object is the deployment's `budget` field.